Replacing or removing a header works without matching its exact casing in the `anthropic` Python SDK 1.x, even when the SDK supplied that header itself. A custom entry written in lower case overrides an earlier header of the same name written in mixed case, since the later entry wins. To take a header out altogether, the tool is `omit`, which also compares names without regard to case.